**Versioning tool call results in MCP**

Being able to version the results of primitives, tool calls above all, is what the Model Context Protocol (MCP) maintainers expect from adding ETag support to caching. The Transports Working Group is to take this on, according to the roadmap of 2026-11-16, which makes no firm commitments. The work builds on caching that already arrived in the protocol revision that was latest at that date. Under Specification Enhancement Proposal SEP-2549, that revision gave resource reads and list results two fields, `cacheScope` and `ttlMs`.